# Worked example: canceling a Claude Message Batch on Google Cloud

A developer uses the Claude Message Batches API on Google Cloud (Anthropic managed) and notices that a Message Batch, meaning a group of requests processed under one ID, was built from the wrong prompt. The developer cancels it:

```bash
curl https://claude.googleapis.com/v1/projects/$ANTHROPIC_GOOGLE_CLOUD_PROJECT/locations/global/workspaces/$ANTHROPIC_GOOGLE_CLOUD_WORKSPACE_ID/invoke/v1/messages/batches/$MESSAGE_BATCH_ID/cancel \
    -X POST \
    -H 'Content-Length: 0' \
    -H 'anthropic-version: 2026-10-21' \
    -H "Authorization: Bearer $(gcloud auth application-default print-access-token)"
```

On this platform, the URL path itself names the project and the workspace ID, and `gcloud auth application-default print-access-token` supplies the bearer token.

The cancel endpoint replies with a `MessageBatch` object. This sample 200 response, with illustrative values and a Claude API `results_url`, shows its shape:

```json
{
  "id": "msgbatch_013Zva2CMHLNnXjNJJKqJ2EF",
  "archived_at": "2024-08-20T18:37:24.100435Z",
  "cancel_initiated_at": "2024-08-20T18:37:24.100435Z",
  "created_at": "2024-08-20T18:37:24.100435Z",
  "ended_at": "2024-08-20T18:37:24.100435Z",
  "expires_at": "2024-08-20T18:37:24.100435Z",
  "processing_status": "in_progress",
  "request_counts": {
    "canceled": 10,
    "errored": 30,
    "expired": 10,
    "processing": 100,
    "succeeded": 50
  },
  "results_url": "https://api.anthropic.com/v1/messages/batches/msgbatch_013Zva2CMHLNnXjNJJKqJ2EF/results",
  "type": "message_batch"
}
```

The developer reads `request_counts` first. Its five counts are `canceled`, `errored`, `expired`, `processing` and `succeeded`, and in this sample they add up to 200 requests. The value of `canceled` is 10, which is the number of canceled requests.

That figure says nothing about which ten requests they were. To find them, the developer checks the individual results within the batch. In the sample, `results_url` follows the pattern `https://api.anthropic.com/v1/messages/batches/{message_batch_id}/results`, with the batch's `id` filling the placeholder.